During code review on a hotel concierge app using Claude Fable 5.1, a pull request moves a setting from the replay script into the shared request builder "so both paths match". The app still trims old tool results from its history.

The reviewer should block it. The setting is the behavior field (`drop_block` or `error`) for preserved thinking, the Claude API check that each `thinking` block matches the conversation before it. The field opts requests into enforcement one at a time, which is what makes it suitable for testing: a replayed request is checked while the rest of production is untouched. In the shared builder, every request carrying it would be enforced, and every conversation that breaks today would at once start losing its reasoning under `drop_block` or failing under `error`. The field stays out of production code until the history edits, such as the trimming, are fixed.